**Q: Must an alert for Security posture activities use `created_at` as its clock? I figured that's the only timestamp that counts in the Compliance API Activity Feed.**

There is another option: alert on the time your integration stored the activity. Anthropic's guidance "Detect changes in Security posture" covers that approach for SIEM alerts.

The two times can be far apart. On an activity recording a new attestation, `created_at` is when the person attested. Security posture activities can become queryable late, with a `created_at` already in the past, and the daily 15-day re-read picks up ones that surface as much as 14 days afterward. Such an activity is new to your SIEM at the moment it is stored, even though its `created_at` may be days old.